A `download_completed` report rides on the result of whatever call is running when the file finishes. In the Claude API's browser use tool (`browser_toolset_20260801`), a `screenshot` result would hold the image, a text block such as `Screenshot captured.`, and this `browser_state` block with the full tab inventory:

```json
{
  "type": "browser_state",
  "tabs": [
    { "tab_id": "tab-1", "title": "Documentation", "url": "https://example.com/docs" },
    { "tab_id": "tab-2", "title": "Pricing", "url": "https://example.com/pricing", "active": true }
  ],
  "state_changes": [
    {
      "type": "download_completed",
      "download_id": "dl-1",
      "url": "https://example.com/pricing/price-list.csv",
      "path": "/home/user/downloads/price-list.csv",
      "size_bytes": 48213
    }
  ]
}
```

Claude receives the text, a blank line, and then:

```text
Download completed with download_id: dl-1, URL: "https://example.com/pricing/price-list.csv". Saved to "/home/user/downloads/price-list.csv". Size: 48213 bytes.
```